**Some Claude API model IDs end in eight digits and others stop after the version number. How do I tell which style a given model uses?**

Check whether the model belongs to the Claude 4.6 generation or later. That generation is where the naming scheme changed:

```text
Before 4.6:     claude-{name}-{major}-{minor}-{YYYYMMDD}
4.6 and later:  claude-{name}-{major}[-{minor}]
```

The eight digits are a snapshot date in year, month, day order. Claude Haiku 4.5 predates the change, so its ID is `claude-haiku-4-5-20251001`. Claude Opus 4.6 and Claude Opus 5 are on the newer side, giving `claude-opus-4-6` and `claude-opus-5` with no date. The square brackets mark the minor segment as optional, since major-version releases leave it out. Both styles identify a pinned version of the model.